**Q: I have telemetry turned off in VS Code itself. Am I right that the Claude Code extension follows that setting?**

Yes, since Claude Code 2.1.311. While VS Code's telemetry setting is off, the extension starts Claude Code sessions with `DISABLE_TELEMETRY` set. Those sessions send no usage metrics and no error reports. They also fetch no feature flags, which is a third effect of the same change. The behavior depends on the state of VS Code's own setting: the extension sets `DISABLE_TELEMETRY` for the sessions it starts while that setting is off.